Five phrases, "video sdk macos", "zoom video mac", "macos custom video", "mac desktop video sdk" and "video sdk cocoa", make up the `triggers` list of one skill in the Zoom plugin found in Anthropic's knowledge-work-plugins repository. The same header also carries this setting:

```yaml
user-invocable: false
```

The skill declared this way is `zoom-video-sdk-macos`, which deals with custom macOS desktop video session apps built on the Zoom Video SDK.